**Update Bundle Plugins and Bundles managed in claude.ai**

Update Bundle Plugins, the beta Claude API method at `POST /v1/organizations/claude_tag/bundles/{bundle_id}/plugins`, does not work on every Claude Tag Bundle. Some Bundles are managed in claude.ai, and a request that tries to update the Plugins of one of them returns HTTP 400. Code that calls the method across many Bundles should expect this status for those Bundles.